Choosing between a message queue and direct API calls between services is the kind of question that can be answered with an options analysis, a set of trade-offs and a recommendation, written up as a structured architecture decision record (ADR). Existing decisions can be evaluated as well as new ones created. Anthropic's knowledge-work engineering plugin handles both jobs through its `/architecture` command.